Render's official MCP server, which lets AI apps and agents manage Render infrastructure through natural language, scopes all of its actions to a workspace that the user chooses. Creating services, provisioning Postgres, triggering deploys and streaming logs all happen within that choice. Three tools in its Claude marketplace listing concern workspaces:

```
list_workspaces
select_workspace
get_selected_workspace
```